# `media_params` in the Zoom plugin's manual RTMS media handshake

`media_params` is the part of the media handshake that sets stream formats in the Zoom plugin's manual RTMS example (anthropics/knowledge-work-plugins). It sits beside `payload_encryption: false`. The audio block asks for raw audio at 16kHz, mono, L16 PCM, as a mixed stream in 20ms chunks. The transcript block asks for English text with a fixed language and no auto-switch.

```javascript
payload_encryption: false,
media_params: {
  audio: {
    content_type: 2,            // RAW_AUDIO
    sample_rate: 1,             // 16kHz
    channel: 1,                 // Mono
    codec: 1,                   // L16 (PCM)
    data_opt: 1,                // Mixed stream
    send_rate: 20               // 20ms chunks
  },
  transcript: {
    content_type: 5,            // TEXT
    src_language: 9,            // English
    enable_lid: false           // Fixed language, no auto-switch
  }
}
```